The status and fallbacks of Box, Intralinks, Datasite, CT Corp and Slack are recorded under Integrations in the practice profile of Anthropic's corporate-legal plugin (repository anthropics/claude-for-legal). Matter workspaces (deal rooms), the location of the closing checklist and the cadence of the VDR (virtual data room) watcher are grouped as Workflow. The escalation chain, deal team, board secretary and entity management owner come under People. A user sees these groups, with their current values, by running `/corporate-legal:customize`.